**Reading the account record at startup**

Dmitri, a freelance consultant, writes Rust tools for several clients and keeps each client's Claude Platform account details in a hand-edited config file that keeps going stale. He would like a tool to ask the API for the record when it starts. The Anthropic Rust SDK has a beta method for this, `client.beta().organization().retrieve(OrganizationRetrieveParams)`.

The call sends `GET /v1/organizations/me`. The path ends in the fixed word `me` and has no placeholder for an organization identifier. Awaiting the call returns a `BetaOrganization`, the SDK's type for the organization record. Dmitri calls `retrieve` directly on `organization()`, which he reaches through `client.beta()`, and passes an `OrganizationRetrieveParams` value as the argument.

```rust
// params is an OrganizationRetrieveParams;
// awaiting yields BetaOrganization
client.beta().organization().retrieve(params).await
```